A workspace administrator has been asked to let an AI agent look at monitoring dashboards, and he wants to know whose account it would use and how often he would have to configure it. Anthropic's CI on-call setup, described by engineer Sachin Malhotra on August 18, 2026, offers one model. There, Claude Tag has its own service account, with access to the tools an Anthropic CI engineer needs, such as Datadog or Grafana. An administrator set this up one time for the channel. The team also set Claude up to watch other relevant Slack channels besides the on-call one, each of which has Claude Tag as a member. The reason is context: those channels carry service alerts, configuration changes and updates on PRs (pull requests).